**We're writing a generic Java wrapper that can replace any Claude Messages field with raw JSON or drop it entirely. Which fields should the wrapper refuse to touch?**

Exclude `model` and `maxTokens` from both operations. The Anthropic Java SDK lets you override a documented body parameter with a `JsonValue` (raw JSON) and omit some required ones with `JsonMissing.of()`, but neither works for these two on a Messages request.

With a `JsonValue` override, `create()` and `createStreaming()` throw an `AnthropicInvalidDataException`, because the SDK reads both parameters before it sends the request. If you omit either parameter, both methods also throw an exception.

Your wrapper should handle two more cases. A non-null `thinking` value can't be a `JsonValue` either, and `createStreaming()` throws an exception when `messages` is omitted.